A math-olympiad training site already uses Claude Platform on AWS and wants a Claude Mythos model to compose proofs at `high` effort, then drop to `low` for formatting hints in the same thread.

The mid-thread drop is per-message effort, a Messages API beta that sets the new level with an empty `system` message. Claude Platform on AWS lists neither Mythos version for it, so the site needs a different AWS route, and the version decides which one:

- **Claude Mythos 5.1** is listed on Amazon Bedrock, enabled with the `mid-conversation-output-config-2026-07-01` beta header.
- **Claude Mythos 5.2** is listed on Amazon Bedrock (`bedrock-runtime`), where that same value goes in the request body's `anthropic_beta` array.

Neither Bedrock route lists both versions. If the site prefers to remain on Claude Platform on AWS, it can choose a non-Mythos model from that list, such as Claude Opus 5.6 or Claude Fable 5.2.